**Q: How do I get out of the C# MCP client's chat? And what if I hit Enter on a blank line?**

Type `exit`. The comparison ignores case, so `EXIT` or `Exit` ends the session too. A blank or whitespace-only line is not sent to Claude, and the client prompts again. The loop in the C# Model Context Protocol (MCP) client tutorial begins as follows:

```csharp
PromptForInput();
while(Console.ReadLine() is string query && !"exit".Equals(query, StringComparison.OrdinalIgnoreCase))
{
    if (string.IsNullOrWhiteSpace(query))
    {
        PromptForInput();
        continue;
    }

    // send query to Claude and print the reply

    PromptForInput();
}
```

Queries are read with `Console.ReadLine()`. `PromptForInput()` is a small helper function that prints `Enter a command (or 'exit' to quit):` followed by a `> ` prompt.